`api.push_message(Message::mock("Hi"))` queues a canned reply on the mock that comes with Anthropic's beta Rust SDK for the Claude API. Here `api` is a `MockHttpClient`, available after `cargo add --dev anthropic --features test-util`. The code under test receives `api.client()`.

```rust
let api = anthropic::transport::mock::MockHttpClient::new();
api.push_message(Message::mock("Hi"));
let client = api.client();
```